A team writing a server-monitoring copilot in Go shows a rotating set of canned messages like "Still investigating" while the model queries logs. They would rather show what Claude Sonnet 5.5 has actually found. Their requests use adaptive thinking.

Claude Sonnet 5.5 already writes notes between tool calls, and the longer ones come back as progress-update `thinking` blocks whose text is empty by default. Three steps expose a summary of each note on the Claude API:

1. Set the thinking `display` field to `"updates"`. The field is named `Display` in Go and C#, and `display_` in Ruby.
2. Send the beta `thinking-display-updates-2026-08-18` in the `anthropic-beta` header.
3. Render every `thinking` block that has text.

These steps apply to adaptive thinking only. Under the `between_tools` thinking type, the blocks hold summaries already and sending `display` returns a 400 error.